Substituted fonts in a deck, design or prototype made with a Claude design system point to missing files. A typeface may be listed by name on the design system's page, yet without the actual font file Claude has no way to use it, and another font appears in its place. The remedy is to add those files to the design system through its Typography section. Design systems are offered in beta to Pro, Max, Ultra, Team and Enterprise users and are unavailable on the Free plan.